`custom_id` identifies each entry of a call to Claude's Message Batches API, including entries that use the same PDF. In this Python example, one base64 string, `pdf_data`, serves both a specific question and a request for 5 key insights:

```python
def entry(custom_id, prompt):
    return {"custom_id": custom_id, "params": {
        "model": "claude-opus-5-6",
        "max_tokens": 1024,
        "messages": [{"role": "user", "content": [
            {"type": "document", "source": {
                "type": "base64", "media_type": "application/pdf", "data": pdf_data}},
            {"type": "text", "text": prompt},
        ]}],
    }}

client = anthropic.Anthropic()
message_batch = client.messages.batches.create(requests=[
    entry("my-first-request",
          "Which model has the highest human preference win rates across each use-case?"),
    entry("my-second-request", "Extract 5 key insights from this document."),
])
```

Both entries include the document, while the prompt and identifier differ.